**Spelling of `max_iterations` across Anthropic SDKs**

`max_iterations` caps how many iterations the beta SDK tool runner performs while it runs tools for Claude. The setting is optional, and four SDKs name it differently:

| SDK | Name |
|---|---|
| Python, TypeScript, Ruby | `max_iterations` |
| C#, PHP | `maxIterations` |
| Java | `.maxIterations()` |
| Go | `MaxIterations` |

In every case the runner stops looping when it reaches the limit that you set.